A market researcher complains that Claude's web lookups sometimes miss the point. Her administrator wants to see in the company's collector what was searched for and what page text came back.

Claude Desktop on 3P (third-party deployments) controls this with `otlpContentCapture`, "Content capture", available since version 1.15962.0. It lists the content categories sent unredacted to your collector:

- `userPrompts`: what users type, and also Claude's responses
- `assistantResponses`: Claude's responses
- `toolDetails`: tool inputs, such as a web search query
- `toolContent`: tool outputs, such as page text
- `rawApiBodies`: request and response bodies

For this case the two tool categories fit:

```json
{
  "otlpContentCapture": ["toolDetails", "toolContent"]
}
```

Adding `userPrompts` would bring in Claude's responses along with the prompts. What users type in a rating of a response is always sent, regardless of this list.